**Q: Someone told me OpusClip shipped a production customer dashboard in one week with Claude Code. Accurate?**

Not quite. What OpusClip delivered in one week with Claude Code was a customer dashboard prototype. It used real data, and Anthropic's case study says it bought the engineering team time to build the production version. The same case study lists another time saving: renewal brief preparation dropped from hours to minutes per account, and it is now fully automated and visible in HubSpot. Before Claude Code, that prep meant manually screenshotting dashboards, downloading contracts, pulling transcripts, and copying notes for each account.